A student building his first coding assistant with the Claude Agent SDK has written a function that checks file edits. He can't work out how to get the agent to call it, or whether the value it returns will have any effect.

He needs to register the function as a hook, a callback tied to an agent event. Defining one takes three steps: choose an event, add a matcher if he wants one (it is optional), and write the callback function. When an agent event matches the registered hook, the SDK calls the callback and applies whatever it returns. In Python:

```python
from claude_agent_sdk import ClaudeAgentOptions, HookMatcher

async def check_edit(input_data, tool_use_id, context):
    return {}  # no decision, normal permissions apply

options = ClaudeAgentOptions(
    hooks={"PreToolUse": [HookMatcher(matcher="Write|Edit", hooks=[check_edit])]}
)
```

Here `PreToolUse` is the event, `"Write|Edit"` is the matcher, and `check_edit` is the callback.